**Opening a run of a scheduled task**

A run of a Claude Code cloud scheduled task (formerly a routine, in research preview) opens as a full session when you click it on the task's detail page. In that session you can see what Claude did, review the changes, create a pull request, or continue the conversation. The **⋯** menu beside the session title holds the actions to rename, archive, or delete the run's session.